Context lifecycle levers on Claude Platform, namely context editing, compaction and pruning in the agent's own code, pay only when a session is long enough to need them. Anthropic measured them on an earlier model without preserved thinking. On a 20-issue triage run they saved little or nothing, and context editing raised the cost by 73%. On the long run, pruning saved 39%, compaction saved 32%, and context editing left the cost unchanged. Pruning should not be used on models with preserved thinking.